The product manager of a home-network troubleshooting bot asks for a small "conversation condensed" badge in the chat window, perhaps with the recap shown beneath it. The bot is written in Go and uses compaction, the beta Claude API feature enabled with `compact-2026-01-12` on `client.Beta.Messages.New`.

The badge is easy to build. With the Anthropic Go SDK, the code loops over `resp.Content` and checks each block with a type assertion to `anthropic.BetaCompactionBlock`, the block that carries the compaction summary.

```go
for _, block := range resp.Content {
    if _, ok := block.AsAny().(anthropic.BetaCompactionBlock); ok {
        fmt.Println("compaction block")
    }
}
```

Showing the recap is the part to drop. A compaction summary can hold secrets, so it should be neither shown nor logged. The blank identifier in the assertion discards the block's value and keeps only the fact that one was present, which is all the badge needs.